During a Claude Code Remote Control session, the computer running the session may be in another room while you work from a phone or a different browser. A browser window opened on that computer wouldn't help you authorize a claude.ai connector. To keep one from opening when you fetch the authorization link, for example over SSH, add `--no-browser` to the login command, then open the printed claude.ai link wherever you are:

```bash
claude mcp login "claude.ai Slack" --no-browser
```